A theater-lighting rental company's engineer has a sticky note with four jumbled chores for linking claude.ai to an inventory server: edit YAML, talk to the admin, run OpenSSL, put a key away.

These are the steps of the "Your own CA" option in a Helm install of a Claude Enterprise MCP tunnel, and they have an order:

1. Create a certificate authority (CA) for this tunnel only, in a new, empty directory.
2. With an Owner, add the CA to the tunnel.
3. Give the CA to the setup component. Replace the `certificates` block in `values.yaml`, then create the Secret from the directory that holds `ca.crt` and `ca.key`.
4. Move `ca.key` from the directory where it was created to your secrets manager.

Step 3 uses these two pieces:

```yaml
certificates:
  caSecret: tunnel-ca
```

```bash
kubectl -n mcp-tunnel create secret generic tunnel-ca \
  --from-file=ca.crt --from-file=ca.key
```